"Can you verify those facts?" is the sort of follow-up question that points at nothing in particular in an answer. Specificity is what gives a reflection prompt its value, so a generic one like this defeats the purpose of offering it. That is the position taken by the discernment-nudge skill, which Anthropic publishes in its anthropics/skills GitHub repository to guide how Claude writes the questions it appends after a substantive reply.